`limits.max_model_request_bytes`, `limits.max_event_read_bytes` and the server memory limit are values to carry into the old release's files in a self-hosted Claude Managed Agents rollback. A session that has outgrown the old release's limits ends permanently at its next turn. Repeat the current memory limit in `server.resources.limits.memory` on Kubernetes, or on the server's service in the old `docker-compose.yml` on Docker Compose. Copy either `limits` value if you raised it, except for 0.16.x or earlier, which doesn't start with either setting.